The `content-creation` skill in Anthropic's marketing plugin gives five rules for web copy on landing pages and product pages. Writers should lead with benefits, not features, and use "you" language that speaks to the reader directly. Jargon is kept to a minimum unless the audience expects it. Every section should answer "so what?" from the reader's perspective. Friction is reduced through fewer form fields, clear next steps and trust signals placed near calls to action (CTAs).